**Timeline: How Bito's Claude-Powered Agents Developed**

**2023: launch.** Bito released its AI-powered developer agents. CEO and Co-Founder Amar Goel said the main objective from the start was to bring AI smoothly into the daily work of software developers, so that they could write excellent, clean code more productively and efficiently.

**First product: the AI Code Review Agent.** Bito's first innovation was an agent for reviewing code. In Goel's words, it "completes a detailed code review like a human."

**Later: Bito Wingman.** More advanced tools followed, among them Bito Wingman, which Goel described as "a coding agent that understands complex commands and acts on your behalf." Wingman connects to Jira and Confluence, from which it can retrieve and understand scoped tasks. It then writes or refactors code and goes on to compile, review and test it. Anthropic's case study on Bito said that Claude 3.7 Sonnet provided Wingman's advanced reasoning capabilities.

**2025: from assistance to action.** Goel said that "Bito Wingman pushes the boundaries of 'coding' in 2025." His point concerned a change in the kind of tool on offer: away from assistive tools and toward agentic systems, meaning software that acts on a developer's behalf. He linked that direction to the company's work with Anthropic, saying that "Anthropic's innovation and platform accessibility are crucial to Bito's mission to redefine developer productivity."

Across this sequence, Bito's products moved from reviewing code toward an agent that takes a defined task and carries it through writing, compiling and testing.